Cowork, the part of the Claude desktop app for longer agentic work, reports a kernel limitation on Linux (beta) when two conditions hold together: `/dev/vhost-vsock` is missing, and the running kernel has no module directory under `/lib/modules`. Its message says that the kernel doesn't include the virtualization support Cowork needs and that this support can't be added manually. ChromeOS and container-based Linux environments commonly have this combination.